# A note to a teammate who knows the Messages API web tools

You asked whether our Messages API domain filters carry over to Claude Managed Agents, which is in beta under the header `managed-agents-2026-04-01`. The field names do. You still write `allowed_domains` or `blocked_domains`, now on the `web_search` and `web_fetch` entries of the agent toolset instead of on the tool in a request. Four things change:

| Topic | Rule in Managed Agents |
| --- | --- |
| List length | At most 64 domains per list |
| Paths | Not accepted on `web_fetch` domains |
| Characters | ASCII only |
| `max_uses`, `citations`, `cache_control` | Not available on the toolset |

The character rule is easy to miss. The Messages API takes a Unicode domain entry, although it recommends against one. Managed Agents refuses that entry in either list, so write an internationalized name in its `xn--` (Punycode) form.

A list that is too long, a `web_fetch` path or a non-ASCII domain surfaces early. The API validates these settings when you create or update an agent, and when you create or update a session that supplies `tools`. It rejects format and limit violations with a 400 `invalid_request_error`.

Acceptance at that stage is not permanent, though. When a session first initializes the tool, it checks the configuration a second time. A setting that passed earlier but is invalid by then causes a `session.error` event, after which the session returns to `idle` and makes no retry. Our event handling should therefore watch for `session.error` even after a clean create call.